**Other files in `/etc/claude-desktop-ssh.new`**

`/etc/claude-desktop-ssh.new`, the replacement settings folder on a host for Claude Desktop SSH remote sessions, also takes any other files that administrators keep in `/etc/claude-desktop-ssh`. Put them in before the two folders are swapped. They must come from the administrators' own copies and never from the old folder, which is being replaced because another account may have been able to change what it holds.